The MCP group charter template is the structure that each Model Context Protocol Working Group or Interest Group uses to document its mission, scope, leadership and work. Defined in SEP-2149 (created 2025-01-15, Final status), the template was adapted from Kubernetes governance structures. It was then tailored to MCP's specific needs, which had been identified through community interviews.